A field-inspection reporting vendor is writing a runbook for ending a utility client's contract. The client has dedicated environments on Claude Platform, and the vendor wants the steps in the right order.

The client's record is a user profile attached to one or more workspaces. Removing it takes four steps through the Admin API, which needs admin access:

1. List the workspaces, read every page, and match the profile's ID in `user_profile_id`. On Claude Platform on AWS, repeat this in each AWS account and region in use.
2. Take out what is still needed, and delete what must be erased. Files and message batch results can't be downloaded or deleted after archiving.
3. Archive each workspace. This is irreversible and stops all requests through it. The Claude Console can also archive a workspace.
4. Delete the profile with `DELETE /v1/user_profiles/{id}`, sent through a workspace that isn't archived.